**Q: We aren't on AWS, so reauthentication can't break a long MCP Task for us, can it?**

It can, on a different schedule. On first-party Claude Managed Agents (beta), a session can require reauthentication once it is several days old. If that happens before an MCP Task ends, the session goes idle with an error and the script doesn't get the task's result. An MCP Task is an MCP call that can run past the usual MCP tool time limit in a session with async tools.

Start long MCP Tasks in a new session instead of one that has been around for days. The trigger of 6 hours after the last user event is the rule for Claude Platform on AWS.